"Ten minutes of setup gets you a working profile. A month of use gets you one that reads like you wrote it yourself." The profile in that claim is the practice profile, a law school clinic's configuration in Anthropic's legal-clinic plugin, and it improves through adjustment. When a skill's output seems wrong, some position usually needs tuning, and a request like "change my escalation threshold to Y" or "update my playbook to prefer X" leads the relevant skill to record it. Claude ends setup with this explanation under the cold-start-interview skill in the claude-for-legal repository.